**Uploading memory changes when a sandbox container stops**

When the container of a self-hosted Claude Managed Agents (beta) session is stopped, the Python SDK worker inside can upload changed memory files and remove the memory store directories before exiting. Cancellation gives it that chance. Run the session as an asyncio task, cancel it on `SIGINT` or `SIGTERM`, and suppress the resulting `asyncio.CancelledError`. Here `worker` is an `EnvironmentWorker`, and the code sits in an async function:

```python
task = asyncio.create_task(worker.handle_item())
loop = asyncio.get_running_loop()
for signum in (signal.SIGINT, signal.SIGTERM):
    loop.add_signal_handler(signum, task.cancel)
with contextlib.suppress(asyncio.CancelledError):
    await task
```

The link between signal and cancellation is `loop.add_signal_handler` with `task.cancel`.